Triple Whale's Claude-powered agents make recommendations about marketing spend, and Anthropic's case study records one customer's result from acting on them. That customer followed an agent's exact recommendation to scale specific areas of marketing spend and achieved its highest revenue day ever, surpassing its previous record by $200,000. The figure describes one customer's experience.